**Q: Hi! I've just started with MCP and would love to chat with people who work on it. Is there somewhere public to do that, or is it invite-only?**

There is a public place. The Model Context Protocol (MCP) project maintains a public Discord server at https://discord.gg/modelcontextprotocol. It has open chats for interest groups, which are the MCP groups that identify and articulate problems the protocol should address through open discussion.

Not every channel is necessarily visible to everyone, because the MCP project may have private channels for certain communications. The interest group chats, however, are open.